To show that treatment groups were comparable when a trial began, a protocol can lay out participants' age, sex, race and ethnicity, how long and how severely they have had the disease, what treatments they had before, and their starting efficacy and lab values. Counts with percentages suit the categories, while mean ± SD and median (range) suit the measurements. Arranged under Intervention Arm, Control Arm and Total columns, this becomes Table 1, which the Step 4 operations reference of the clinical-trial-protocol skill in Anthropic's anthropics/healthcare repository places in protocol Section 9.4.5.